**Only want batch limits for a workspace. Filter?**

Use `group_type`, an optional query parameter on the Claude API's beta List Workspace Rate Limits endpoint (`GET /v1/organizations/workspaces/{workspace_id}/rate_limits`). It narrows the results to one type of rate-limit group and accepts six values: `batch`, `files`, `model_group`, `skills`, `token_count` and `web_search`. For batch limits:

```bash
curl "https://api.anthropic.com/v1/organizations/workspaces/$WORKSPACE_ID/rate_limits?group_type=batch" \
    -H 'anthropic-version: 2026-10-21' \
    -H "Authorization: Bearer $ANTHROPIC_API_KEY"
```

The endpoint returns only workspace-level overrides by default, so if the workspace has no override for its batch limits, add `include_inherited=true` to see the values that it inherits from the organization.